**Why a chip does not approve a staged change under host approval**

Approving a staged change belongs to host code whenever the anthropics/commerce-agents reference merchant agent runs with host approval on: only the host writes the approved ids that `apply_change` checks before it performs the platform write. The agent's instructions line up with that arrangement. Under host approval (`require_host_approval`), the merchant agent's prompt says that a chip neither approves a change nor applies one.